**Can I model `actor.type` as a strict enum for Safety Case message reads?**

I like to raise on unknown values so that bad data gets caught early.

**Answer:** Avoid raising here, because an unknown value can be perfectly valid. Message reads in the Safety Cases API (beta, part of the Compliance API) have three fields for which Anthropic can introduce more types: `actor` (the recorded sender), `read_reason`, and `content_unavailable_reason`. Values you see today, such as `user_actor` for `actor` or `safeguards_review` for `read_reason`, aren't a closed set. Give your code a fallback branch that accepts an unfamiliar type and carries on, so that a new one doesn't stop you from saving a flagged message before it expires.